Thirty-four graded rows and 34 traces per variant come from running seventeen tasks twice each. That is the size of both the baseline and v1 (`diagnostics` called as a tool) in a recorded run of the support-desk example from anthropics/single-agent-loop-kit. Although today's eval counts nineteen tasks, this run is scored only on t01 to t17, the set that existed then. The model setting was `KIT_MODEL=claude-opus-5`, the date was 2026-10-09, and the harness raised no errors. The kit keeps it as its as-tool example run.